A company whose Claude Enterprise has a parent organization and several child organizations manages its connector domain restriction in one place, the parent. The choice made there reaches all of the child organizations, so the whole Enterprise is covered. The control in question, which blocks Claude accounts outside the Enterprise from connecting supported services with an email address on a verified domain, is "Restrict verified-domain connectors to your enterprise."